At 75% of an organization spend limit, and again at 90%, admins receive a notification. Both thresholds fall below the limit itself, so the notices arrive while spending is still approaching it. These two admin notifications belong to the spend alerts feature of Claude Enterprise, which uses a different pair of thresholds, 75% and 95%, for notifying users.